**`example.com` in the web allowlist let agents read `docs.example.com`. So `example.com` in the Git host list covers `git.example.com` too, right? (Self-hosted Claude Managed Agents.)**

No, the two allowlists match differently. In `web_tools.allowed_domains`, which limits what agents read through `web_search` and `web_fetch`, each entry includes its subdomains, which explains what you saw. In `git.allowed_hostnames`, which lists the Git hosts that a session's repositories can be on, the hostname must match exactly. Wildcards aren't available there, and an entry doesn't extend to subdomains. Give `git.example.com` an entry of its own in `git.allowed_hostnames`, and do the same for every other Git hostname that your sessions use.